**Questions and answers about Daloopa for Claude**

**What does the Daloopa listing claim about accuracy?**
The entry for Daloopa on the Claude marketplace states that it "Provides a zero-hallucination foundation for any quantitative financial analysis in Claude." Hallucination is the term for content that a language model generates without factual grounding. The wording applies to the foundation, meaning the data beneath an analysis, and it is the listing's claim rather than a reported measurement.

**What kind of work does that claim cover?**
The stated scope is quantitative financial analysis of any kind carried out in Claude.

**What does the listing say stands behind the numbers?**
It names SEC filings (filings made with the U.S. Securities and Exchange Commission), investor presentations and any public financial documents as the origin of Daloopa's fundamental data, which it calls high quality. Each data point, it says, is overlaid with a hyperlink leading to the document that the figure came from.

**How many tools does the Daloopa connector give Claude?**
It offers three. Their names are `discover_companies`, `discover_company_series` and `get_company_fundamentals`.

**Which tool name refers to fundamentals?**
The word appears in `get_company_fundamentals`. The remaining two, `discover_companies` and `discover_company_series`, share the prefix `discover_`.

**Does the marketplace entry document how each tool is called?**
It does not. The entry lists the three tool names under a "Tools" heading and shows no inputs or outputs for them.